`None` and `Other` should be left out of the answer options when Claude questions a user while customizing a plugin. The stated reason is that a Skip button and a free-text box for custom answers are always part of AskUserQuestion. This rule and its rationale come from "Knowledge MCP Search Strategies", a reference file of the cowork-plugin-customizer skill in Anthropic's knowledge-work-plugins GitHub repository.